Reading through a shopping assistant's code, a new maintainer notices that the shared tool registry includes `load_skill`, yet the Agent SDK version never registers it. He also finds a folder of skill files that Git does not track, and asks how skills get loaded at all.

In `shopping_agent_sdk`, part of Anthropic's `anthropics/commerce-agents` repository, skills are loaded by the Claude Code CLI's `Skill` tool. The function `ensure_project_skills` links `../skills/*` into the package directory's gitignored `.claude/skills/`, which explains the untracked folder, and the options allow the `Skill` tool for those skill names. The static prompt from `shopping_agent.prompt` carries the same skill index. On top of it comes `SKILL_TOOL_ADAPTER`, defined in `commerce_common/agent_sdk.py`, which points the model at `Skill` instead of `load_skill`.